A Claude Enterprise member who is switched to the "Custom" role with no group, or with no custom role reaching them through a group, loses every feature that role-based permissions govern. To prevent that, confirm ahead of time that each person being migrated sits in one or more groups assigned to a custom role. That confirmation is the step of verifying group and role assignments, and it belongs before the migration.